A call that sets both an `effort` value and a JSON schema ends up with a single argument for the two on `anthropic` Python SDK 1.x. On 0.x the schema could sit in a dict `output_format`, apart from the other settings. That form is gone, and the schema joins whatever is already in `output_config`, under `"format"`. In the example, `config` is the dict that the Claude API call passed before and `Order` is a Pydantic model.

```python
client.beta.messages.create(
    ...,
    output_config={**config, "format": {"type": "json_schema", "schema": Order.model_json_schema()}},
)
```